**Q: Our old chats survived every Claude Desktop update so far, even with retention configured. Safe to assume v6.28899.2 leaves them alone too?**

No. Claude Desktop v6.28899.2 (2026-11-19) changed `chatSessionRetentionDays` and `coworkSessionRetentionDays` in third-party deployments. Soon after updating, the app could delete idle chats, along with their artifacts, and Cowork tasks that older versions had kept. The deletion was permanent.

To keep them, administrators had to set all three retention periods to 3650 days. Timing and location both mattered: the change had to be made before updating, and in the configuration that sets those periods.